Lucas, a chemistry graduate student, now has two places to use Claude: the account his university provides and the Free account he created earlier with the same university email. He has been keeping two browsers open because he assumes that is the only way to reach both.

He can switch inside Claude instead. A Claude for Education user who was added to the university's single sign-on (SSO) application, and who has an existing Free, Pro, or Team account under the university email, can toggle between the Education account and the previous account. Lucas clicks the profile icon showing his initials in the bottom left corner to move from one to the other.

This toggle applies to users who were added to the SSO application, since they are the ones who maintain access to their earlier accounts when SSO is enforced.